The `user` role carries the partial response when an interrupted Claude Messages API stream is continued on Claude 4.6 and later models. The new request adds a user message containing the text received so far plus an instruction to continue from where the model left off. Claude 4.5 and earlier models use the other role: there, the saved text forms the beginning of a new assistant message. Capturing the content and resuming the stream are the same for both groups. Streams with structured outputs or strict tools are re-sent rather than continued.